**Is there a separate beta client class for Claude in .NET?**

*My app makes ordinary requests plus one beta request, so I figured I'd need to construct two different kinds of client. IntelliSense isn't showing me a second one.*

One type covers both. In the Anthropic C# SDK, `AnthropicClient` lives in the `Anthropic` namespace and is created like this:

```csharp
using Anthropic;

AnthropicClient client = new();
```

Non-beta calls go through `client.Messages`, and beta calls, meaning features behind an `anthropic-beta` header, go through `client.Beta.Messages`. The split you were expecting shows up in the request and response types instead. The `client.Messages` path uses types from `Anthropic.Models.Messages`, while `client.Beta.Messages` uses types from `Anthropic.Models.Beta.Messages`.